**`output_config.effort`, thinking settings and cache invalidation**

`output_config.effort` is a Claude API request value whose change can invalidate cached content, much as a change to thinking parameters does. For thinking, switching modes or changing the budget in extended mode invalidates cached message prefixes in prompt caching. It can invalidate cached system prompts and tools too. The reason is that the thinking configuration is rendered into the prompt, so altering it alters what the cache has to match.